**I figured I could update the conflicting Claude Tag credential in place, whatever kind it is. Mine is a different type, though. Same procedure?**

No, the update route is for matching types. When the Claude Tag API (beta, Claude Enterprise organizations only) returns `credential_already_exists` (`409`) and your credential has another type, you replace the existing one in two steps: delete the credential named in `error.details.credential_id`, then resend your request.

Weigh two risks first. You can't undo the deletion, and the resent request can still fail with another error, so the old credential could be gone before yours is stored. Read the existing credential before you delete it, since it might hold someone else's secret, which you can't restore.